Every morning, Sofia, a QA analyst, re-enters six MCP servers into a containerized testing UI and signs in to each protected one again. She has started keeping the addresses in a text file to paste from.

The MCP Inspector container stores its server list, OAuth state and secrets under `/home/node/.mcp-inspector`. That path sits in the container's writable layer, so `--rm` discards it and each run starts empty. Mounting a volume there keeps the data:

```bash
docker run --rm -p 127.0.0.1:6274:6274 \
  -v mcp-inspector-data:/home/node/.mcp-inspector \
  ghcr.io/modelcontextprotocol/inspector
```

The volume has a side effect that Sofia needs to know about. It turns on file storage of secrets, and the file is plaintext unless she supplies a key, which is handed to the container as a file through `MCP_INSPECTOR_SECRET_KEY_FILE`.